**Our agent only reads records, but the handy key I have can also delete them. Fine to vault it as is?**

Get a narrower key. When you store an API key as an `environment_variable` vault credential in Claude Managed Agents (beta), the agent doesn't see the value, since the sandbox holds a placeholder. Its outbound requests still carry the real key after substitution, though, so the agent can perform any action that the key permits. With your key, that includes deletes.

Permissions beyond what the task requires increase the potential damage if the agent behaves unexpectedly. For an agent that only reads records, store a key limited to reading. The credential's `allowed_hosts` and `injection_location` settings scope the hosts and request parts that receive the secret, while the key's own permissions determine what it can do there.